The GitHub action for security reviews in Claude Code automatically analyzes each pull request when it is opened. According to Anthropic, the result is a consistent security review process across an entire team. The company says this ensures that no code reaches production without a baseline security review. Anthropic made the claim in its August 6, 2025 announcement of the action.